Search results might lack content from the stretch between an organization's key setup and December 10, 2026. On Claude Enterprise, the condition is the date on which the key was added: it must be earlier than December 10, 2026 for this window to apply. An item from the window might stay out of search until its next update. The key here is a customer-managed encryption key (CMEK), which the organization supplies to encrypt covered data.